**Q: A friend says Sonnet 4.6 went away on December 8, and I remember December 17. Which of us has the date right?**

Both of you, because the removal of Claude Sonnet 4.6 came in two steps. December 8, 2026 was the date for the model selector in Claude, and it applied to the Free, Pro, Max, and Ultra plans. December 17, 2026 was the date for the model list in Claude Code, and it applied to the Pro, Max, and Ultra plans. Your friend is probably thinking of the Claude apps, while your date matches Claude Code. Neither date applied to Team and Enterprise plans or to Claude Platform (API), which the change did not affect.